Tomasz can't add a second company login to his publisher's email domain in Claude. One subsidiary, it turns out, still uses just-in-time (JIT) provisioning.

What he's attempting is split domains: one verified domain signing in through several identity providers (SSO applications). It's in beta for parent organizations enrolled in centralized management, on Enterprise plans and Claude Platform, and it has preconditions. Every organization under the parent must use SCIM directory sync or invite-only provisioning, where admins add users by invitation. A domain can't get a second identity provider while any organization uses JIT, or while Microsoft Login is turned on for that domain.

So the subsidiary has to leave JIT first. If Microsoft Login is the obstacle, Tomasz contacts his account team to turn it off. The account team is also who to talk to about split domains with JIT provisioning.